**Beyond scores, what can I log per run in hillclimb's state.json? And is `model` the one I asked for?**

The `model` field is the id of the model that produced the rep, taken from the response. It is one of several optional extras on a `RepResult` (a single run) in the hillclimb state schema (v2):

- `explanation`: judge rationale per metric, `{ [metric_id]: string }`
- `perf`: runtime numbers, `{ [perf_field_id]: number }`
- `attachment`: a relative path to a per-rep output screenshot
- `transcript`: the conversation as `Turn[]`

```json
{
  "scores": { "tone": 8 },
  "explanation": { "tone": "Friendly and concise." },
  "perf": { "out_tokens": 212, "latency_s": 3.1 },
  "attachment": "shots/case-9-rep0.png",
  "transcript": [{ "role": "user", "content": "Draft a welcome note." }]
}
```